**I administer Claude for our company. How does memory work on Team and Enterprise, and who turns it on?**

Two parties are involved on Claude's Team and Enterprise plans. Admins control the availability of memory in Organization settings. Separately, memory is off for individual users until they turn it on, so making it available as an admin does not switch it on for each person. That differs from the Free, Pro, Max, and Ultra plans, where memory is on by default. Claude's memory works across chat and Cowork in the cloud, and everything it remembers is listed under Topics in Settings > Your Claude, where a user can edit or delete any item.